**Forum answer: "Where is the memory directory in my Amazon Bedrock sandbox?"**

*Question.* I'm building a research agent with Claude Managed Agents on Amazon Bedrock and want it to remember findings between sessions. My system prompt tells it to look for a mounted memory directory in the sandbox, and it finds nothing. What am I missing?

*Answer.* There is no such directory on Bedrock. Memory stores, the Managed Agents feature that keeps information across sessions, are available there in beta for all models, so your model choice isn't the obstacle. What differs is the route to the data: the Bedrock service runs memory tools, and the agent reaches the store through those tools rather than through a path mounted in the sandbox. Remove the instruction about the directory from your prompt.

For the setup itself, follow AWS's documentation. That is where configuring memory stores on Bedrock is described.

While you're in the code, check which beta header your memory store requests carry, because examples written for another platform will have a different one:

| Platform | Header for memory store requests |
| --- | --- |
| Amazon Bedrock | `managed-agents-2026-04-01` |
| Claude API | `agent-memory-2026-07-22` |
| Claude Platform on AWS | `agent-memory-2026-07-22` |
| Claude Models on Google Cloud (Anthropic managed) | `agent-memory-2026-07-22` |

Don't send `agent-memory-2026-07-22` to Bedrock. Note too that Claude Platform on AWS is a separate row from Amazon Bedrock despite the similar name, so a snippet labelled for one doesn't carry over to the other.